**Code review: a multiple-choice request half migrated to Claude Sonnet 5.6**

The change below moves a Python call on the Claude Messages API from Claude Opus 4.5 to Claude Sonnet 5.6. Only the model ID was edited.

```python
message = anthropic.Anthropic().messages.create(
    model="claude-sonnet-5-6",
    max_tokens=1,
    messages=[
        {"role": "user", "content": question},
        {"role": "assistant", "content": "The answer is ("},
    ],
)
answer = "The answer is (" + message.content[0].text
```

**Comment 1: the last message.** An `assistant` message at the end is a prefill, and Claude Sonnet 5.6 returns a 400 error for it. Remove it so that `messages` ends with the `user` turn.

**Comment 2: nothing else asks for a bare letter.** The prefill set the format and skipped the preamble. Move both jobs to the system prompt, which is the `system` field: request a direct answer made of only the letter.

**Comment 3: `max_tokens=1`.** Thinking is always on for this model, and thinking tokens count toward `max_tokens` on models where thinking is always on or on by default. Leave room for the full response.

**Comment 4: the last line.** Index `0` may hold a `thinking` block, and there is no longer a prefill to join.

Suggested revision:

```python
message = anthropic.Anthropic().messages.create(
    model="claude-sonnet-5-6",
    max_tokens=1024,
    system="Answer directly with only the letter of the correct option.",
    messages=[{"role": "user", "content": question}],
)
answer = next(block.text for block in message.content if block.type == "text")
```

Please also validate `answer` before using it, since the `system` instruction doesn't guarantee how the text starts.